A desktop support engineer at a university is building a software image for Windows, Mac and Linux machines, and she wonders whether git has to be part of it. The university distributes its plugins to Claude Desktop on 3P (third-party) through a plugin marketplace, a `marketplace.json` catalog kept in a git repository.

A git-hosted marketplace calls for git on each device: Git for Windows on Windows, the Xcode Command Line Tools on macOS, and the `git` package on Linux. With Claude Desktop 20.12914.0 or later she can skip that installation, unless a marketplace entry in the configuration sets this:

```json
"credentialKind": "userGit"
```

One more exception applies. Marketplaces that users add themselves in **Code** still need Git, so researchers who add their own marketplaces there need it installed.